**After we added lots of rules and product details to the system prompt, thinking blocks started appearing on trivial turns with Claude Sonnet 5. Coincidence?**

Probably not. Large or complex system prompts can make Claude Sonnet 5 emit thinking blocks more often than you want. Adaptive thinking is on by default for this model, and what triggers it can be steered through the prompt. Try guidance like this:

```text
Thinking adds latency and should only be used when it will meaningfully improve answer quality, typically for problems that require multistep reasoning. When in doubt, respond directly.
```

Don't assume the change is free. Measure its effect on performance, as you would with any prompt edit, before you ship it.